Some people asking a moving company for a quote mention their floor number, and others don't. The developer let the field be left out, then wrote a second pass that rereads each message to recover floors missing from Claude Sonnet 5's JSON.

That second pass can be replaced by a schema change in structured outputs, the Claude Platform feature that holds a response to a JSON schema. Claude 5.5 and earlier models can skip an optional property listed before a required one. To avoid a lost value, mark every property as required and allow `null` wherever the input might lack a value:

```json
{
  "type": "object",
  "properties": {
    "floor": { "type": ["string", "null"] },
    "address": { "type": "string" }
  },
  "required": ["floor", "address"],
  "additionalProperties": false
}
```

The pattern has a cost. A type array is a union type, and on these models each property that allows `null` counts toward the limit of 16 union-type parameters per request.